**My code assembles Claude requests from templates, and tracking which block should carry the cache marker is a chore. Any shortcut?**

There is one. The Claude Messages API accepts `"cache_control"` as a top-level field of the request body, at the same level as `model` and `messages`. Set it there and the API places the prompt-cache marker for you, on the last cacheable block.

```json
{
  "model": "claude-opus-5-6",
  "max_tokens": 16000,
  "cache_control": {"type": "ephemeral"},
  "system": [{"type": "text", "text": "<large shared prompt...>"}],
  "messages": [{"role": "user", "content": "Summarize the key points"}]
}
```

The automatic rule is "last cacheable block". When you want to pick the spot yourself, write `cache_control` inside the block that ends the stable part of your prompt. Either way, verify hits in the response's `usage.cache_creation_input_tokens` and `usage.cache_read_input_tokens`.